More experienced students gain from instruction that mirrors real-world complexity. An educator can provide this by opening the AI Fluency Framework at any competency, such as Discernment instead of Delegation, and shifting between competencies flexibly without following a set order. In Claude Academy's course on teaching AI Fluency, starting anywhere and moving freely in this way is named the non-linear approach.